Amazon Bedrock, as distinct from Amazon Bedrock (bedrock-runtime), offers preserved thinking through the Messages API for four models only: Claude Fable 5.1, Claude Opus 5.5, Claude Sonnet 5.5, and Claude Haiku 5.5. Preserved thinking determines which thinking blocks, the reasoning sent back from earlier turns, Claude can use. The bedrock-runtime offering has a separate listing that covers all nine supported models.